**Vault URI, Key name, Tenant ID: the Azure inputs for adding a CMEK key in Claude**

**Vault URI**, **Key name** and **Tenant ID** are the three Azure values required by the person who adds an Azure Key Vault key to Claude as a customer-managed encryption key (CMEK). They apply on both Claude Platform and Claude Enterprise. The key name is the name given to the key in the vault. The other two come from `az keyvault show`, where they are the vault's `properties.vaultUri` and `properties.tenantId`.